After every tenth job, a pet-adoption site throws away its session and creates a fresh one, because the developer once saw the eleventh job refused. The rotation solves a problem that doesn't exist.

The jobs are workflow runs in Claude Managed Agents (dynamic workflows, beta, header `managed-agents-2026-04-01`), each an execution of a program that the agent writes to run many agents. A session may start any number of runs over its life. The cap is on runs open at the same moment: 10 by default, with idle runs counted.

When the agent tries to open one more, the server refuses. The agent's tool call gets an error, and the client receives a `workflow_run.error` event whose `error.type` is `max_workflow_runs_error`. The developer can wait for a run's `workflow_run.status_ended`, or send a `user.message` asking the agent to stop its runs.